**Giving Claude Tag its own credential for a service**

For Claude Tag to reach a service with an API key or similar credential that no user owns, the credential is held by the agent identity (Claude's service accounts). An Owner or a Claude Tag admin sets this up under **Claude's access**, on the **Claude's connectors** tab. The service added there, which can hold one credential or several, is called a connector.